A drone-mapping company is retiring the old identity system whose signed tokens its build jobs present to Claude Platform. The DevOps engineer wants to see which token issuers the Anthropic organization has on record and archive the obsolete one from a script.

Workload identity federation lets automated jobs exchange an identity token (a JWT) for access, and its federation issuers are an Admin API resource at `/v1/organizations/federation_issuers`. The Python SDK, from the August 26, 2026 releases on, has `create`, `list` and `archive` on `client.beta.organization.federation.issuers`. The CLI uses `ant beta:organization:federation:issuers create|list|archive`.

```python
for issuer in client.beta.organization.federation.issuers.list():
    print(issuer)
```

An Admin API key will not work here. Federation issuer endpoints are OAuth-only and require an `org:admin` bearer token, which the client reads from `ANTHROPIC_AUTH_TOKEN`. If `ANTHROPIC_API_KEY` is also set, the SDK and CLI use the key instead.